The cloud browser and the password sign-in form were the subjects of a follow-on penetration-testing engagement that Anthropic described as running in its safety post, first published October 23, 2026 and revised December 10, 2026. That work followed an earlier test in which an outside penetration-testing firm, given access to Anthropic's source code, examined Claude Duet.